The "Backend Issues" entry in the Debugging Guide of the archived repository anthropics/riv2025-long-horizon-coding-agent-demo handles two symptoms for the demo's coding agent. If database operations fail, the agent logs queries before execution, checks connection status, and verifies that data types match the schema. If an API is not responding, it logs the method, URL, body and headers of the incoming request:

```javascript
console.log('[Endpoint] Request received:', {
  method: req.method,
  url: req.url,
  body: req.body,
  headers: req.headers
});
```